"It's only 300,000 characters" is how a developer at a data-center colocation reseller justifies using Claude Haiku 5.5's lowest rates in a cost forecast for one long sublease.

That length is likely to cross a price line. Anthropic's legal summarization estimate puts a 300,000-character agreement at about 108,000 input tokens, based on a measured rate of about 1 token per 2.8 characters. Claude Haiku 5.5 charges long-prompt prices once a prompt exceeds 100,000 tokens, so an agreement of this size is billed at $0.50 USD per million input tokens and $2.50 USD per million output tokens. The lower rates of $0.10 USD and $0.50 USD apply only at or under 100,000 tokens.

The 108,000 figure is an estimate drawn from one sample agreement. For the reseller's actual document, the check is to run token counting with the model set to `claude-haiku-5-5` and compare the result with 100,000.